**Q: Mid-run nudge for an agent that has stopped reporting? Claude Mythos 5.1 on Amazon Bedrock, and the system prompt already asks for notes.**

Follow the pattern called "Reminding a quiet agent to send progress updates." Progress updates are the short notes Claude Mythos 5.1 writes before tool calls, and it writes fewer of them in long tool chains and at higher effort. The pattern has two parts:

1. Count the silent tool-calling steps, meaning the ones that arrive without an update.
2. Send a turn-scoped system message that asks Claude for an update.

Spotting silence is easiest with `display: "updates"`, where any `thinking` block that has text is an update. That value needs the `thinking-display-updates-2026-08-18` beta; without it, the request returns a 400 `invalid_request_error`. On Bedrock's `bedrock-runtime`, send the beta in the request body's `anthropic_beta` array.